**Does counting tokens first eat into my Messages API rate limit?**

*A colleague told me that calling the token counter before every Claude request effectively halves how many messages we can send, since each one becomes two API calls. True?*

Your colleague is mistaken. On the Claude API, token counting and message creation each have their own rate limits, and the two are independent. A call to `messages/count_tokens` draws only on the token counting limit and leaves your message creation allowance untouched. The reverse holds as well: creating messages uses none of your counting allowance. You do still need to stay under the counting endpoint's own requests-per-minute limit, which is set by your usage tier.